Amazon Bedrock supports private customization of Anthropic's Claude models. On this fully managed foundation model service, users can adapt the Claude models with their own data, using techniques such as fine-tuning and Retrieval Augmented Generation, usually shortened to RAG. Those two are examples of the techniques available for tailoring Claude models privately in Amazon Bedrock.